An accountant in the United Kingdom was already paying for a Claude subscription in May 2025. She hesitated to invite friends for a prize drawing, worried that winning would waste the weeks she had already paid for. Her colleague, who paid nothing for Claude, wondered whether a win would bring a bill.

The Official Rules of the Claude 4 Invite Sweepstakes, Anthropic's referral promotion from May 22 to June 4, 2025, covered both cases. The prize was four months of the Claude Max 5x Plan. Winners who were current subscribers received a pro-rata refund, meaning money back in proportion to their remaining subscription time. Non-paying users received the subscription at no cost. A win would therefore have refunded the accountant's unused time, and her colleague would have paid nothing. Prizes were limited to one per person and were not transferable.